**Custom URI schemes for MCP resources**

Custom URI schemes let a Model Context Protocol (MCP) implementation identify resources, the context data that servers expose to clients, with something other than `https://`, `file://` or `git://`. Specification version 2026-07-28 allows them freely but sets a hard rule: they MUST be in accordance with RFC 3986 while taking the guidance for the standard schemes into account. That guidance includes the recommendation to keep `https://` for resources that a client can load from the web on its own.